You can write either a function or a class when your code needs to surround each HTTP request that a PHP application sends to the Claude API. With a function, supply any callable whose arguments are the request and `$next`, the closure that continues toward the API. With a class, put those arguments on a `handle()` method, implement `Anthropic\Middleware`, and pass an instance. The Anthropic PHP SDK calls this code middleware and takes either kind through the `middleware` request option.

```php
use Anthropic\Middleware;
use Psr\Http\Message\RequestInterface;
use Psr\Http\Message\ResponseInterface;

final class PassThrough implements Middleware
{
    public function handle(RequestInterface $request, \Closure $next): ResponseInterface
    {
        return $next($request);
    }
}

$client = new Client(requestOptions: ['middleware' => [new PassThrough()]]);
```